`oauth.scope` is a string of space-separated OAuth scopes that Claude Desktop on 3P requests when signing in to a remote MCP server defined in `managedMcpServers`. Left unset, the app asks for the scopes that the server advertises. It becomes required once the entry uses `tenantId`, `autoConnect`, or `omitResource` (the setting that sends no resource parameter).

```json
"oauth": {
  "clientId": "<client-id>",
  "tenantId": "<tenant-id>",
  "scope": "<scope-1> <scope-2>"
}
```